Claude Tag read-only mode blocks manual edits to Claude's setting values. While it is on, claude.ai and Slack refuse a person who tries to turn Claude on or off, and they also refuse changes to other setting values, including the instructions and the model. The mode helps preserve what scripts or Terraform set through the Claude Tag API, a beta available to Claude Enterprise organizations only.